`model` takes an inference profile ID when you create an agent with Claude Managed Agents on Amazon Bedrock (beta); the C# and Go SDKs capitalize the field as `Model`. A sample value for a US region is:

```text
us.anthropic.claude-sonnet-5-5
```

The prefix at the start of the ID determines where the Claude model runs. Prefixes include `us.`, `eu.` and `global.`, and AWS lists the IDs that each region offers.